**My agent is dozens of cached turns deep and I need to impose a new coding rule. I also have a deadline note that keeps changing. What's the right tool?**

Both cases fit mid-conversation system messages in the Claude Messages API: messages with `role` `"system"` appended to `messages`, available on models such as `claude-opus-5-6`.

The rule is a mid-session policy change, and persona changes work the same way. An instruction like "from now on, write all SQL as parameterized queries" would force the entire history to be reprocessed if you added it to the top-level `system` field. Appended as a message, it leaves the cached prefix intact.

The deadline is per-turn context that needs system-level weight but changes too often for the cached prefix. Freshness notes and tool-availability changes belong to the same group.